A developer at a freight logistics company is writing a Go provisioning tool that tells Anthropic about the company's own Amazon S3 bucket. She has started a helper that stamps authentication, version and beta headers onto each call, and wonders how much of it she needs.

For these calls, none of it. Her tool sets up customer-owned storage, part of Enterprise Frontier Safeguards (in beta), which keeps a workspace's Sealed Safety Data in a bucket in your own cloud account. On the Admin API requests involved, the Go, Java, PHP, Ruby and Rust SDKs supply the credential and the `anthropic-version` header themselves. Requests about External Storage, Anthropic's record of the bucket, also get `anthropic-beta: efs-2026-10-01` from the SDK.

One case remains manual: workspace requests that set `inference_data_privacy` need `efs-2026-10-01` passed to the SDK by the caller.